Looking for sessions or environments on the client of Anthropic's official C# SDK? They appear one level down, in the beta area, next to agents: the paths are `client.Beta.Environments`, `client.Beta.Sessions` and `client.Beta.Agents`, along with related namespaces. All of them belong to Managed Agents, a Claude Platform feature that the C# SDK supports as a beta.